An integration that worked last week might now get `404` for a Slack channel it has been addressing all along through the Claude Tag API (beta, for Claude Enterprise organizations). Either the resource is gone or its identifier changed. Try listing the workspaces: if that request errors too, keep what you stored, since it might still be good, and deal with that error first. Otherwise, look up the present value. Slack's own IDs lead to the current channel ID, and the workspace list shows the current workspace ID.